A production planner recognizes a bracket in a new price request: the shop ran revision B last year, and the customer's drawing now shows revision C. He assumes pricing can begin from last year's sequence of operations, the routing.

The customer-inquiry-intake skill in the Claude for Manufacturing plugin says otherwise. It assigns each line a geometry path, a label for what the part's shape can be read from. A new revision of a part the plant has run before is `C2`, the path for a drawing, because the drawing is the geometry. The earlier revision's routing and actuals are history for the quote-build skill, not a model to adapt. Claude doesn't present the old routing as the pricing starting point, since a routing for another revision is superseded.

Classifying only reads the package and never builds anything, and a line is never relabelled to a path it is not.